Route handlers that call the Zoom API need a bearer token, and in the Zoom plugin's Redis-cached Server-to-Server OAuth example (anthropics/knowledge-work-plugins) they do not fetch it themselves. A handler such as the one that lists users hands a ready-made config object to axios:

```javascript
const ZOOM_API_BASE = 'https://api.zoom.us/v2';

const response = await axios.get(
  `${ZOOM_API_BASE}/users`,
  req.headerConfig // Token from middleware
);
```

The token was attached to that object earlier in the request by the Express middleware `tokenCheck`, which stores it on `req.headerConfig`.